A C++ application on Windows needs an `IZoomVideoSDK` pointer before it can call anything on the Zoom Video SDK's main interface, and it needs a way to destroy that object afterward. The Zoom plugin for Claude, kept in anthropics/knowledge-work-plugins, gives a pair of factory functions for these jobs in its Windows API reference. The pointer comes from `CreateZoomVideoSDKObj()`, and teardown is done by `DestroyZoomVideoSDKObj()`, which is called with no parameters and gives nothing back.

```cpp
IZoomVideoSDK* sdk = CreateZoomVideoSDKObj();
// ... use the SDK through sdk ...
DestroyZoomVideoSDKObj();
```